**Worked example: routing three messages to Anthropic**

Three people each need to reach Anthropic, the company behind Claude. Their cases show which messages go to Anthropic's designated contact for authorities and regulators and which go elsewhere.

**Case A.** An official at a regulatory body is preparing a formal request that asks Anthropic for documentation. Regulators and government authorities can email Anthropic directly, so the official opens the Claude Help Center article "Point of Contact for Authorities and Regulators," finds the dedicated address there, and sends the request to it. Official requests for information follow the same route as official requests for documentation.

**Case B.** An employee of a government authority, acting for that authority, is filing a submission that asks Anthropic to remove certain content. This is a governmental removal submission, so it goes to the same dedicated email address that the official used in Case A.

**Case C.** A Claude user wants a piece of content removed and comes across the email address for authorities. The goal resembles the one in Case B, but the route is different. The address is reserved for government authorities and regulators, and removal requests from users are handled through Anthropic's Illegal Content Reporting mechanisms. The user submits the request through those mechanisms.

Cases A and B share a channel although they ask for different things, since both come officially from a government authority or regulator. Cases B and C both ask for content removal, yet they use different channels because one request is governmental and the other comes from a user.